**Two terms in the retry rules that cover more than they seem to**

An invoice-extraction service on claude-sonnet-5-5 requests JSON through `output_config.format`, and on some calls it obliges the model to use a tool. After a refusal, the developer must choose between continuing the partial response and resending the request unchanged. The rules for that choice mention `output_format` and a "forced" `tool_choice`, and the developer isn't sure that either describes this service.

Both do. In fallback credit (beta), where a retry on another model redeems `stop_details.fallback_credit_token`, the retry-form rules use these terms as follows:

- `output_format` stands for `output_config.format` too. Whatever is said of the first holds for the second.
- A `tool_choice` counts as forced when its type is `any` or `tool`.

A helper that classifies requests should therefore check both format fields and both `tool_choice` types.